An operations lead is writing a short handbook for new hires on the fund accounting team. One page should list exactly which commands their Claude setup offers for close and reconciliation work, and he needs the names spelled correctly.

The Fund Admin plugin for Claude includes six skills:

- `accrual-schedule` builds the period-end accrual schedule.
- `break-trace` follows a reconciliation break to its source transaction or posting.
- `gl-recon` reconciles the general ledger (GL) to the subledger.
- `nav-tieout` ties an LP (limited partner) statement to the fund's NAV (net asset value) pack.
- `roll-forward` builds a roll-forward schedule for a balance-sheet account.
- `variance-commentary` writes flux commentary for P&L and balance-sheet lines over threshold.

Each skill in Fund Admin handles one task, so the handbook can pair every name with the job a new hire would reach for it to do.